The optional integer `jwt_lifetime_seconds` controls how long the JSON Web Token (JWT) signed for a Claude Tag `oauth2_jwt_bearer` credential is valid. The Claude Tag API (beta, Claude Enterprise organizations only) accepts 1 to 3,600 and returns `400` with no error code for any other value. This Python request uses 600:

```python
from pathlib import Path

import anthropic

client = anthropic.Anthropic()

credential = client.beta.organization.claude_tag.bundles.credentials.create(
    "capp_011CZkZjLP1cWxj5EtMmdgbq",
    display_name="Customer records",
    allowed_hosts=["crm.example.com"],
    auth={
        "type": "oauth2_jwt_bearer",
        "private_key": Path("private-key.pem").read_text(),
        "token_endpoint": "https://login.example.com/oauth2/token",
        "issuer": "crm-client",
        "audience": "https://login.example.com",
        "jwt_lifetime_seconds": 600,
    },
)
```